**Setting what Claude Code may do without asking**

An organization can share control of Claude Code's permissions with developers or keep it centrally. In the shared arrangement, which Anthropic's November 23, 2026 enterprise security guide calls baseline, deny and ask rules are managed by admins while allow rules may come from developers. In the central arrangement, called locked, bypass mode is disabled and the only rules and hooks (actions run automatically at fixed points in a session) that apply are the admin's. Three settings produce the locked result:

```
allowManagedPermissionRulesOnly
allowManagedHooksOnly
permissions.disableBypassPermissionsMode
```